`client.Beta` is the part of an `AnthropicClient` through which the Anthropic C# SDK exposes Managed Agents, a beta feature of Claude Platform. Three of the entry points are `client.Beta.Agents`, `client.Beta.Sessions` and `client.Beta.Environments`. They are not the complete set, because related namespaces support Managed Agents alongside them. All three named paths carry the `Beta` segment, which matches the beta status of the feature.